**What the refusal fallback middleware intercepts and what it ignores**

The client-side refusal fallback middleware (beta), which retries refused Claude requests on another model, acts on Create a Message calls made through the SDK's beta namespace. Streaming and non-streaming calls both count. Any other call passes through it untouched. Two PHP clients are affected by the namespace requirement: the ones for Amazon Bedrock (`bedrock-mantle`) and Microsoft Foundry have no beta namespace, so developers using them write the retry themselves.